In some applications, the developer does not script the route that Claude takes. The developer supplies a set of basic tools, and Claude is the one expected to come up with a plan, apply those tools, and work creatively through challenges until the task is complete. An application structured this way is an agent, as opposed to a workflow, which runs a predefined series of Claude calls.